**The resumption token and Message Batches**

A resumption token is what lets a paused turn continue under Resumable Messages, and in the Claude Message Batches API it can expire soon after the batch ends. When a batched request uses Resumable Messages, a result typed `succeeded` may be a paused turn rather than a finished one. Check each such result for a pause and resume the turn promptly, before the token lapses.